`pandadoc-html-design` is a skill included in the PandaDoc plugin for Claude. According to the plugin's marketplace listing, it designs a PandaDoc document or template as HTML and runs a check that the HTML converts into editable content. The skill fixes every error and every warning that this check returns, and only then creates the document or template.